A ski resort publishes morning snow reports written by Claude, and its developer tests prompt changes with two tangled scripts. The one that draws charts opens the log folders directly, so every renamed folder breaks the charts.

Hillclimb eval reporting for the Claude API splits this job in two. An adapter reads the run directory in whatever layout it happens to have and produces `state.json`, which follows hillclimb state schema v2. A renderer takes that state and builds `report.html`. The `state.json` file is the single handoff between the two.

For the resort's developer, all knowledge of folder names and log formats belongs in the adapter. The adapter has to emit the three required arrays, `metrics`, `variants` and `examples`, and can add optional fields as the data allows. The renderer shows the fields that are present and hides the ones that are absent.